Moving an application to a different Claude model calls for the migration guide of that target model, because the Claude Platform docs provide these guides model by model. To learn which guides exist and pick the right one to fetch, begin at `https://platform.claude.com/docs/en/about-claude/models/migration-guide.md`. That starting point is the Migration Guide page, which lists them.